**Q: I deliver our Claude Desktop on 3P config from a bootstrap server, and the OAuth client secret helper isn't taking effect until each user okays it. I thought admin-supplied settings applied silently. Why the approval?**

The `oauth.clientSecretHelper` field in `managedMcpServers` is a consent-required setting, and the delivery route decides whether consent is needed. A value that a bootstrap server delivers applies only after the user approves it. The exception is when machine-scoped device management set that bootstrap server's address, in which case no approval is asked for. The `trustBootstrapDelivery` key overrides this default.

Other routes skip the approval step entirely. A helper value set in an MDM profile, the local configuration file or the Enterprise Admin Console needs no approval from the user.